Selections larger than 22KB once failed to reach the clipboard in Claude Code on Windows, and copied content appeared in process command-line arguments that EDR/SIEM security telemetry could see. One clipboard change resolved both problems. Shell handling on Windows changed alongside it: PowerShell replaced Bash as the primary shell whenever the PowerShell tool is enabled, and detection began covering PowerShell 7 from the Microsoft Store, from an MSI without PATH, or as a `.NET global tool`. All of this shipped in Claude Code 2.1.126.